**Separating fast mode from standard-speed usage in the Console**

An organization billed through the Claude Console pays for Claude Code fast mode together with its other API usage. To see how much came from fast mode and how much from standard speed, open the Console's Usage page or Cost page, set a date range in which fast mode was used, and open the **Group by** menu. For a range with no fast mode activity, the needed entry is absent. When present, it is labeled **Speed**.